**Q: My understanding is that the clinical-trial-protocol skill doesn't stop at rating clinical hold risk and also writes up how to reduce it. True?**

True. For drug and biologic IND (Investigational New Drug application) requirements, the skill in Anthropic's anthropics/healthcare repository tells Claude to document a clinical hold risk mitigation plan. Three other items go alongside it. One is the IND submission strategy, including whether Type A, B or C meetings are needed. Another is the relevant CFR citations, namely 21 CFR 312 for the IND. The last is compliance with three ICH guidelines: E6 on good clinical practice (GCP), E9 on statistics, and E10 on the control group.